The board is about to approve a supply contract, and the company secretary realises that one director owns part of the supplier. Can that director still sign?

The written-consent skill, in the corporate-legal plugin of Anthropic's claude-for-legal repository, raises this in Step 1. It tells Claude to ask whether any director has a material interest in the action being approved and, if so, to flag it.

According to the skill, a conflict does not always rule out a signature. The conflicted director may still be able to sign, depending on state law and the nature of the conflict. The skill attaches two requirements: the consent should disclose the conflict, and the user should confirm. As with every output of the plugin, the result is a draft for attorney review, not a legal conclusion.